**Q: `mcp-inspector --help` doesn't show me the CLI's options. Where are they? Also, who handles `-V`?**

Without a mode flag, `-h` / `--help` prints the help of the MCP Inspector launcher itself and exits. Add a mode flag (`--web`, `--cli` or `--tui`) and the help flag is forwarded to that client, which prints its own help.

`-V` / `--version` appears in the launcher's help, yet the launcher does not act on it. The flag travels to the selected client, and that client prints the Inspector version. Since web is the default, a bare `-V` goes through the web client.

```bash
mcp-inspector --help        # launcher help
mcp-inspector --cli --help  # CLI help
mcp-inspector -V            # version, via the web client
mcp-inspector --cli -V      # version, via the CLI
```